Something is off at a music school's practice-log app. The developer signed in with `ant auth login` and picked the school's workspace, but his Claude API calls still seem to go out under a key left over from an old hobby project. Signing in again changes nothing.

The likely culprit is an environment variable. The Claude SDK and the `ant` command-line tool use the credentials from a CLI sign-in automatically only when `ANTHROPIC_API_KEY` is not set. Both tools also read that variable on their own, so a key stored there takes priority over the browser sign-in.

He should look for a line like this in his current shell session or his shell setup:

```bash
export ANTHROPIC_API_KEY="sk-ant-..."
```

When the variable is no longer set in the environment where the app runs, the SDK and the CLI fall back to his signed-in credentials.